# The Lead Maintainer role in MCP governance

The Model Context Protocol (MCP) project sets out its roles in SEP-2148, the MCP Contributor Ladder. A SEP is a Specification Enhancement Proposal. This one is a Process SEP, created 2026-01-15, with Final status, and it is preserved as a record of the design as accepted, so later changes are not reflected in it.

At the top of the ladder is the Lead Maintainer, who holds ultimate authority over MCP's direction and governance. The appointment is for life and is reserved for the project's founders. A contributor cannot work toward it, because no advancement path to it is defined. A new person takes it on only through succession, when that becomes necessary.

The role includes every responsibility of a Core Maintainer, the role that holds final decision-making authority for MCP's technical direction. Three duties are added to those: appointing and removing Core Maintainers, having the final word on contested governance decisions, and setting strategic direction for the whole project.

Three privileges come with the position. Where Core Maintainers need multiple approvals, a Lead Maintainer can act alone. A Lead Maintainer can veto any decision and can also appoint a successor.

Succession starts when a departing Lead Maintainer gives written notice, whatever the reason for leaving. If that person is unable to give notice, the process starts once the remaining Lead Maintainer(s) or the Core Maintainers determine that the person is unable to continue serving. As long as at least one Lead Maintainer remains, the remaining ones choose the successor, by majority vote if there are several, and they continue to govern until the appointment is made.